Timers, together with the event inbox (the durable list of incoming events), let always-on agents be proactive. Anthropic's guide "Building always-on agents" says they generally fall into two categories. A follow-up is a deadline the agent sets for itself, such as checking in on a reply. A schedule is a recurring task on a known cadence, such as a daily newsletter. Timers live in their own durable store, usually another database table, since the inbox should only hold events ready to be worked on. Both types can share a similar schema, but a schedule must also track its recurrence.